Enterprise Frontier Safeguards (EFS), Anthropic's beta Zero Data Retention offering, covers requests to the Messages API in a workspace configured for EFS, regardless of model. It does not cover data that Claude Platform features store for their own use, even when that happens within a Messages API request. Examples of uncovered data are code execution containers, Files API uploads, Batch API results, and Claude Managed Agents sessions.